**Q: Experienced API dev here. Which changes can I make to a live Claude conversation without throwing away my cached prompt?**

Claude Platform has three features designed for that, one each for instructions, tools and effort:

- **Mid-conversation system messages** add a system instruction partway through. The top-level system prompt is untouched, and so is the cached prefix before the new message.
- **Mid-conversation tool changes** offer or withdraw tools partway through without changing the tools array, so the cached prefix stays valid.
- **Per-message effort** uses a per-message `output_config` to change the effort level for later turns while keeping the prompt cache. Effort is the setting that controls how many tokens Claude spends on a response.